Architects at a small studio use a C# project portal that asks Claude for client handover packs. The portal currently takes Claude's text and builds the file with its own formatting code, which nobody enjoys maintaining. The developer wants Claude to work from a packaged skill and produce the file itself.

Agent Skills on the Claude API fits, and the C# SDK exposes it on the non-beta endpoint. Two pieces are needed. The first is a `ContainerParams` object whose `Skills` list holds one `SkillParams` per skill:

```csharp
new ContainerParams
{
    Skills = [new SkillParams { ... }]
}
```

The second is the code execution tool class paired with Agent Skills, `CodeExecutionTool20260521`. The similarly named `CodeExecutionTool20260120` is the one paired with programmatic tool calling. The portal sends its request through `client.Messages.*`, and afterwards fetches the output with `client.Files.Download(fileId)` followed by `ReadAsStream()` on the response.